How does a client know it has reached the last page on a Claude Platform Compliance API endpoint that paginates with the opaque `page` token? Directory and project endpoints signal it with `has_more` set to `false`. Session endpoints omit that field entirely, so the end shows up as a `null` token. Before the end, each request reuses the token from the previous response without edits. The field that holds this token, and turns `null` on the session endpoints, is `next_page`.